**`organization_id` redirects a read**

`organization_id` is a query parameter on Plugins API and Connectors API reads in Claude Enterprise. One read covers one organization, and a Compliance Access Key that covers the parent organization defaults to the linked organization it was created in. Passing another linked organization's UUID or `org_`-prefixed ID changes the target. This example uses the beta Connectors API (unavailable with HIPAA readiness enabled), with `read:compliance_org_data` and the Compliance API on:

```bash
curl --fail-with-body -sS \
  "https://api.anthropic.com/v1/organizations/connectors?organization_id=91012d09-e48b-438e-a489-1bebfd8fa6f9" \
  -H "x-api-key: $ANTHROPIC_COMPLIANCE_ACCESS_KEY" \
  -H "anthropic-version: 2026-10-21" \
  -H "anthropic-beta: ce-connectors-2026-09-16"
```